**Doppel's four listed capabilities compared**

The Claude Marketplace listing for Doppel, a social engineering defense platform powered by Claude, names four things that customers can do with it. They differ in what they act on and in what they produce. All descriptions below are the listing's own claims.

| Capability | What it acts on | What the listing says it does |
|---|---|---|
| Digital Risk Protection | Attacker infrastructure | Shows attacks forming, maps the infrastructure across channels, and dismantles it at the source |
| Email Security | The inbox | Catches and takes down sophisticated threats while keeping business moving |
| Human Risk Management | People, AI agents, and workflows | Turns threats into red-team simulations, training, and risk modeling |
| Threat Intelligence | Isolated signals | Links them into a single campaign for a full picture of attacks on the business |

Two of the four remove threats. Digital Risk Protection does so on the attacker's side, taking apart infrastructure that it has mapped across channels. Email Security does so at the inbox, and it is the capability described as self-healing email security, with the added condition that business keeps moving while threats are caught.

Human Risk Management instead prepares the targets. It hardens the people, AI agents, and workflows that attackers aim at, and its raw material is the threats themselves, which become simulations, training, and risk models.

Threat Intelligence is concerned with understanding. Signals that appear unrelated in isolation are joined into one campaign, and the business uses that intelligence to strengthen its defenses.